The policy-monitor skill in the ai-governance-legal plugin of Anthropic's claude-for-legal repository rests on a stated rationale: AI policies drift from practice faster than almost any other policy document. It gives three reasons. The field moves quickly, use cases multiply, and every approved AI impact assessment (AIA) or triage result represents a new commitment that the policy may not have caught up with. Whether it runs as a sweep or as a direct query, the skill's output is the same: the gap, and suggested policy language.